**Continuing a Claude thread in another workspace of a Slack grid**

A company on Slack Enterprise Grid may want a conversation with Claude to move to a team whose channel is in a different workspace. That move is possible if the channel is public, the other workspace belongs to the grid and is paired to the same Claude organization, and the requester and Claude are channel members. It is not possible if the target is a channel shared across workspaces. The Claude Tag command subject to these limits is `!fork`, in its `@Claude !fork #channel <prompt>` form.